`response.model_extra` is an attribute on the Pydantic response models returned by the Anthropic Python SDK, the library for calling the Claude API from Python. It holds every extra field on the model as a dict, where an extra field is a response property that the SDK's types don't document. A single extra field can also be read directly as an attribute. In the code below, `response` is an object returned by an SDK call and `unknown_prop` stands in for the property's real name.

```python
response.unknown_prop  # one extra field
response.model_extra   # all extra fields, as a dict
```